# Decision guide: missing video in a Zoom Video SDK for Web app

Four questions narrow down a failure. The fixes come from the video-sdk/web skill of the Zoom plugin, kept in Anthropic's knowledge-work-plugins repository.

**Is the SDK loaded from the CDN and used in `<script type="module">`?** A race condition is possible, since the SDK may not have loaded when the module runs. The CDN build exports `WebVideoSDK`, so wait until that name is defined. The skill's helper checks every 100 ms, has a default timeout of 10000 ms, and rejects with 'SDK failed to load' when time runs out.

```javascript
function waitForSDK(timeout = 10000) {
  return new Promise((resolve, reject) => {
    if (typeof WebVideoSDK !== 'undefined') {
      resolve();
      return;
    }
    const start = Date.now();
    const check = setInterval(() => {
      if (typeof WebVideoSDK !== 'undefined') {
        clearInterval(check);
        resolve();
      } else if (Date.now() - start > timeout) {
        clearInterval(check);
        reject(new Error('SDK failed to load'));
      }
    }, 100);
  });
}

await waitForSDK();
const ZoomVideo = WebVideoSDK.default;
```

**Is the media stream undefined?** Move `client.getMediaStream()` so that it runs after `await client.join(...)`. Before the join finishes, the call returns undefined, and the skill names this the #1 issue behind failed video and audio.

**Are the missing videos those of people who were already there?** Joining mid-session does not auto-render them. Pause 500 ms after the join, loop over `client.getAllUser()`, and call `stream.attachVideo()` for each user whose `bVideoOn` is true and whose `userId` is not `client.getCurrentUserInfo().userId`.

**Does nothing change when another participant turns video on or off?** Rendering depends on events, so register `client.on('peer-video-state-change', ...)` and read `action` and `userId` from the payload. An `action` of `'Start'` calls for `stream.attachVideo(userId, VideoQuality.Video_360P)` followed by appending the returned element. An `action` of `'Stop'` calls for `stream.detachVideo(userId)`.